An IT administrator, Luca, curates an approved list of MCP servers for his school district, fed from the MCP Registry. One server's history mixes styles: an older entry reads `2025-06-18` and another reads `1.0.0`. Neither is marked as "latest", and his sorting script crashes when it compares them.

Luca's list works as an MCP Registry aggregator, and there is a recommended rule for mixed pairs. When one version is a valid semantic version and the other is not, aggregators SHOULD treat the semantic version as later. Here `1.0.0` is semantic and `2025-06-18` is an allowed non-semantic date, so `1.0.0` ranks later.

The "latest" rule is listed ahead of this one: a version marked as "latest" is treated as later. That can favor a non-semantic version, since the Registry marks an unparseable version "latest" at publication. The MCP Registry is in preview, so breaking changes may occur.